Every month a parcel-tracking service gets a fresh key from its carrier. The developer's rotation job tears down the stored login and rebuilds it from scratch, and he wonders whether all that is needed.

It is not. A credential in a Claude Managed Agents vault, the platform's credential store, can be updated in place for three things: its secret values, its `display_name` and, on environment-variable credentials only, `injection_location`. Rotation changes only a secret value, so an update is enough.

`injection_location` sets which parts of an outbound request receive the secret. On update its fields merge individually, so this turns off body substitution and leaves `header` unchanged (at least one location must stay enabled):

```json
{"injection_location": {"body": false}}
```

Four fields are immutable: `mcp_server_url`, `secret_name`, `token_endpoint` and `client_id`. Altering any of those means archiving the credential and creating a new one.